**Q: I've worked on projects where the people with commit rights just push straight to the repo. I figure MCP's maintainers skip the pull request queue the same way?**

They aren't supposed to. In the Model Context Protocol (MCP) project, Maintainers, Core Maintainers and Lead Maintainers should all use the same contribution process as external contributors rather than making direct changes to repositories.

The expectation applies even to people with elevated access. Maintainers have write access to their respective repositories, and Core Maintainers have admin access to all MCP repositories, yet Core Maintainers use the same pull-request workflow as outside contributors. The project gives two reasons for this practice: going through the normal process provides insight into the intent behind a change, and it creates an opportunity for discussion.